**Bug report: the input CSV is counted as agent output (Claude Managed Agents, Java SDK)**

*Observed.* A dashboard shows how many files each Managed Agents session (beta) produced. For sessions started with one input file, the number is one too high.

*Setup.* Sessions are created with a previously uploaded file, `file`, mounted as a resource. `BetaManagedAgentsFileResourceParams` (package `com.anthropic.models.beta.sessions`) takes the uploaded file's ID in `.fileId(...)` and the mount location in `.mountPath(...)`, and it is passed to `addResource` on `SessionCreateParams` along with an existing agent and environment:

```java
var session = client.beta().sessions().create(SessionCreateParams.builder()
    .agent(agent.id())
    .environmentId(environment.id())
    .asyncTools(BetaManagedAgentsSessionAsyncToolsEnabledParams.builder().build())
    .addResource(BetaManagedAgentsFileResourceParams.builder()
        .fileId(file.id())
        .mountPath("/data.csv")
        .build())
    .build());
```

The dashboard then listed the session's files and counted every entry.

*Cause.* The listing call was correct. It used `FileListParams` from `com.anthropic.models.beta.files`, gave the session ID as `scopeId`, and added the beta `managed-agents-2026-04-01`. The assumption about its contents was wrong: a session-scoped file list holds mounted files too, so the CSV mounted at `/data.csv` appeared next to the real output.

*Fix.* Check `downloadable()` on each entry and pass over those that are not downloadable.

```java
var page = client.beta().files().list(FileListParams.builder()
    .scopeId(session.id())
    .addBeta("managed-agents-2026-04-01")
    .build());

int outputs = 0;
for (var entry : page.autoPager()) {
    if (!entry.downloadable().orElse(false)) continue;
    outputs++;
}
```

The `orElse(false)` makes an entry with no value for the flag count as not downloadable. Code that downloads session output needs the same guard at the top of its loop.